**In my Inference hooks parser I loop over `tool_result.content` as an array of parts. Why am I getting single characters?**

Because the field is a string. In the frames that Inference hooks send to a Claude Enterprise organization's AI security server, the `content` of a `tool_result` block is the tool's output as text, with its parts already joined by newlines. Scan it as one piece of text.

Binary parts don't survive the conversion. An image or similar part is replaced by a placeholder marker, and raw bytes are never sent. To learn whether the call failed, read the block's `is_error` field. Neither `content` nor `is_error` is ever `null`, while `tool_name` and `tool_use_id` on the same block can be.